SEP-3415, the Model Context Protocol (MCP) Events extension created 2026-10-05, holds that eventual consistency with deduplication is sufficient for most agent use cases. The examples it gives are reacting to new emails, triaging alerts and responding to messages. The claim covers most cases and not all of them: a server that needs stronger delivery or ordering guarantees can implement those on its own, because the extension permits them without mandating them.